Shift + Tab is the Claude Code shortcut for changing the permission mode, the setting that governs which actions Claude takes without asking. Each press moves one step through this cycle:

```
auto → manual → acceptEdits → plan
```

A fifth mode, `bypassPermissions`, joins the rotation only when that mode has been enabled. In `acceptEdits`, file edits are approved automatically while shell commands still prompt, and `plan` is read-only. Because shortcuts differ slightly between terminals and IDEs, press `?` during a session to confirm the key for your environment.